# How to copy a session's `/workspace` from a self-hosted Claude Managed Agents server

Use these steps to keep the files of a session on a self-hosted Claude Managed Agents server, for example before you archive the session. The `/workspace` volume is the session's file storage that can outlast its sandbox.

1. **Choose how to reach the files.** Copy them from the session's running container or pod, or mount the volume read-only.
2. **Find the volume.** Its name depends on your deployment:

   | Deployment | Volume name |
   | --- | --- |
   | Docker Compose | `<project>-ws-<session-id>` |
   | Kubernetes | `workspace-<sandbox-name>` |

3. **Pick a tool that doesn't follow symbolic links.** `tar` is one such tool.
4. **Read the output of the copy.** It must have printed no error.
5. **List the archive.** Run `tar -tf` on it and confirm that the files you expect are there.
6. **Unpack it in an empty folder.**

Timing matters most for a session with no `/workspace` volume. Its files exist only as long as its sandbox does, and pausing the agent ends the sandboxes of its sessions, idle ones included. For such a session there is no volume to mount afterward, and unpausing doesn't restore the files.

Make the copy before archiving as well. Archiving can't be undone, and the session can lose `/workspace` at the stack's next check, which can come at once.